Run the eval, read what failed, make a change in the codebase, run the eval once more: repeating this cycle is how a Claude-powered app gets improved against a fixed set of scored cases. A score that no longer moves ends the cycle, and so does an exhausted budget. The cycle is known as the hill-climbing loop, and it is the core of the `/claude-api hillclimb` workflow.